A news aggregator's headline rewriter shares a server with a log shipper and several batch scripts. To get past a permission error, a developer made its identity token file readable by every user on the machine.

That change hands out the rewriter's Claude API access. In the file-based setup for Idira Secure Workload Access (SWA) with Workload Identity Federation, spiffe-helper writes a JWT-SVID, the token that is exchanged for an Anthropic access token, to a file such as `/run/swa-agent/anthropic/token`. Any process that can read this file can call the Claude API as the workload.

Make the file readable only by the workload. Run spiffe-helper as the same user as the workload, and on a systemd host give the helper's service `RuntimeDirectory=swa-agent/anthropic` and `RuntimeDirectoryMode=0700`. Then check that the rewriter can still read `token`.